**Q: What command tests the egress rule on a Linux VM the way the runner experiences it?**

For Claude Code's self-hosted Agent Proxy (public beta), run `egress-check.sh` on a throwaway VM with the runner unit's settings. The script checks that the proxy answers and that other paths, such as DNS, outside hosts and cloud metadata, are blocked by the runner egress rule:

```bash
sudo systemd-run --quiet --pipe --wait -p User=claude -p NoNewPrivileges=yes -p CapabilityBoundingSet= -p 'RestrictAddressFamilies=AF_UNIX AF_INET AF_INET6 AF_NETLINK' -p 'SystemCallFilter=~@keyring io_uring_setup io_uring_enter io_uring_register' -p SystemCallErrorNumber=EPERM -p SystemCallArchitectures=native -p TemporaryFileSystem=/run:ro -p PrivateTmp=yes bash -s < egress-check.sh
```

Running it as root wouldn't test the rule, because the rule lets root through; that root run is the control run you do first. The rule passes when each line starts with `PASS` and the script exits 0.